Optional modules form one of the layers that the Zoom plugin's Meeting SDK Electron architecture guide lists for the Electron wrapper of the Zoom Meeting SDK. The guide, published in Anthropic's knowledge-work-plugins GitHub repository, names five of them: raw data, webinar, AI companion, whiteboard and QA/polling. They appear separately from the feature controllers, which cover areas such as audio, video and chat.